SPIRE Agent determines where SPIRE-based federation with the Claude API applies: any Kubernetes pod, virtual machine or bare-metal host on which the agent runs can use Anthropic's Workload Identity Federation (WIF) with SPIFFE. SPIRE is not the only route for Kubernetes, though. A cluster without it can authenticate using its native projected service-account tokens, an option known as WIF with Kubernetes.